`GET /v1/organizations/analytics/usage_report`, titled Get Token Usage Over Time, is a legacy Claude API endpoint for organizations on a Claude Enterprise plan, called with an API key that has the `read:analytics` scope. It accepts an optional `anthropic-version` header. The response has five top-level fields: `data`, `data_refreshed_at`, `has_more`, `next_page` and `organization_id`, which is the ID of the Organization. New integrations should use `GET /v1/organizations/analytics/usage` instead.

```bash
curl -G https://api.anthropic.com/v1/organizations/analytics/usage_report \
    -H 'anthropic-version: 2026-10-21' \
    -H "Authorization: Bearer $ANTHROPIC_API_KEY" \
    -d 'starting_at=2026-09-01T00:00:00Z'
```